Asked to write a half-page summary of a plugin for his managers, a manufacturing systems analyst needs firm numbers. One line he has read mentions twelve skills and another seventeen, and he is unsure which is right.

Both figures are right for version 1.0.3 of Claude for Manufacturing, an Anthropic plugin in the claude-plugins-official repository. That version has 17 skills in total: 12 atomic skills and 5 chains. Chain 3, for example, is the morning plant pulse. The figure of twelve counts only the atomic skills.

Version 1.0.3 also has 11 contracts. They cover the handoffs between skills and the records that the dashboards and the plant setup keep. He can check the counts in the files, since the skills are in `skills/` and the contracts are in `shared/contracts/`.